Midway through tuning a fantasy-football advice bot built on Claude, the coding agent doing the work hits three temptations. One eval case looks badly written and could be deleted, the agreed spend is nearly gone, and a held-out case keeps failing for reasons its transcript would reveal.

The eval hill-climbing loop settles all three with two non-negotiable rules that apply in every round. First, only transcripts from the train split, the cases set aside for analysis, are ever read. The held-out test case stays closed however puzzling its score is. Second, neither the eval set nor the budget changes without going back to the user. The agent therefore leaves the doubtful case in place and asks the bot's owner about removing it and about paying for more rounds, using the `AskUserQuestion` tool when it is available.